The owner of a small machine shop has not yet recorded which materials, processes and tolerances her plant can handle. An inquiry arrives anyway, and she wonders whether a "bid" would mean the part had been found buildable.

It would not, and the recommendation has to tell her. That record is what Claude for Manufacturing calls the capability profile, captured during `onboarding`. When it is absent, the `customer-inquiry-intake` skill instructs Claude that the bid/no-bid recommendation is "constraint-free and must say so." Manufacturability cannot be checked against a profile that the skill never had. The label matters because an unqualified "bid" that skipped the check reads exactly like one that passed it, and the owner could not tell the two apart.